# A note to a teammate joining our Ruby codebase

Welcome aboard. Our calls to the Claude API go through the Anthropic Ruby SDK, and here is what you need before reading them.

The SDK is a gem named `anthropic`. It needs Ruby 3.2.0 or later, and `bundle add anthropic` puts it in a `Gemfile`. HTTP traffic runs over the standard library's `net/http`, with connections pooled by the `connection_pool` gem. Types and docstrings come in YARD, RBS and RBI.

You will see `Anthropic::Client.new` with no arguments. That works because the key's default source is the `ANTHROPIC_API_KEY` environment variable; writing `api_key: ENV["ANTHROPIC_API_KEY"]` changes nothing. If you use a personal or service account key scoped to the organization, send the workspace ID in the `anthropic-workspace-id` header too. Workload Identity Federation is also an available authentication method.

A plain request looks like this:

```ruby
anthropic = Anthropic::Client.new
message = anthropic.messages.create(
  max_tokens: 1024,
  messages: [{role: "user", content: "Hello, Claude"}],
  model: :"claude-opus-5-6"
)

message.content.each do |block|
  puts block.text if block.type == :text
end
```

Notice that `message.content` is a list of blocks rather than a string, so we test `block.type == :text` before calling `block.text`. Some files write the model as `Anthropic::Model::CLAUDE_OPUS_5_6`; the constant and the symbol are both accepted.

Where a file calls `anthropic.messages.stream` instead, the response arrives over Server-Sent Events (SSE). That method takes the same `max_tokens`, `messages` and `model` arguments, and if the result is stored in `stream`, then `stream.each { |message| puts(message.type) }` walks through what is streamed.